**I'm new to ngrok and keep getting lost in the terminology. Does the Ngrok Agent Skills plugin have anything that explains how ngrok handles traffic?**

The skill for that is `ngrok-engine`, one of six in the Ngrok Agent Skills plugin on the Claude marketplace. It is a reference for ngrok's traffic model, which means it explains what an endpoint is and what happens to traffic at the edge. The three endpoint types it covers are agent, cloud and internal. It also covers bindings and protocols, with HTTP, TLS and TCP named in the plugin's listing.